Employment-at-will, as the hiring-review skill in Anthropic's employment-legal plugin (anthropics/claude-for-legal) defines it, means that either party can terminate the employment without cause or notice, subject to statutory exceptions. The skill states that the concept exists only in the US, where it is the default in most states. It adds that US offer letters often include "at-will" language in order to defeat implied-contract arguments.